**Aren't "tool confirmation" and "custom tool result" the same thing in the Bedrock sessions API? Both seem to be my reply to a tool call.**

They are separate event types with separate jobs. In the response of Send Events for Managed Agents on Amazon Bedrock (beta, `POST /anthropic/v1/sessions/{session_id}/events`), a `BetaManagedAgentsBedrockUserToolConfirmationEvent` is a decision: it approves or denies a tool execution that is pending. A `BetaManagedAgentsBedrockUserCustomToolResultEvent` is an output: the client sends it to provide the result of a custom tool execution.

So pick by what the agent is waiting for. When it needs a yes or no on running a tool, send a tool confirmation. When it needs the result of a custom tool, send a `user.custom_tool_result` whose `custom_tool_use_id` is the id of the matching `agent.custom_tool_use` event.